**I'm new to trade studies. We have criteria, weights and four options, but nobody has run any simulations yet. Will Claude still give us a comparison?**

Yes, with a clear label on it. When analysis results are missing for every option, the trade-study-report skill in the Claude for Manufacturing plugin tells Claude to run the comparison on judgment alone and to say so throughout. Every score has to read as judgment-based, and none may be presented as analysis-based. The disclosure applies throughout the output, so a reader looking at any score can tell what stands behind it. The skill does not run analysis itself. It works from scores that already exist, and engineering judgment counts as one such input when it is stated plainly as judgment.